The legal-builder-hub plugin's `cold-start-interview` skill (anthropics/claude-for-legal) has Claude ask "Want to see what I can help with?" after the practice profile is written. If the user says yes, Claude shows a specific list of what the plugin does, not a generic template. According to the skill, this single offer solves the cold-start problem, where the user doesn't know what to do first, and the value-prop problem, where the user doesn't know what the plugin can do. Claude skips the step if the user already named a concrete first task during the interview.